A memory store mount failure in self-hosted Claude Managed Agents (beta) occurs when a worker claims a session and cannot mount a store attached to it. The worker records the problem in its log and fails the work item, the queue entry for that session. No error event is emitted by the session. Shortly after the claim, it sits `idle` with a `requires_action` stop reason, so the worker's log is the place to find the cause.